A fix that touches one file or one field and takes under an hour is rated small. Rewriting a page or making a batch of edits is rated medium. Anything structural, such as building new pages, changing a template or bringing in a developer, is rated large. These three levels describe how much work each audit finding will take, and they make up the effort scale in the seo-ai-visibility skill's audit checklist in Anthropic's Small Business plugin.